# How streamed requests appear in Anthropic SDK traces

With OpenTelemetry tracing, the Anthropic SDK emits a span (a timed record of one operation) for each request that it sends to the Claude API. For a streamed Messages request, that span is named `anthropic.messages.create`, and three rules govern it.

**Lifetime.** The span stays open until your code either reads the stream to the end or closes it. Code that breaks out of the read loop early must close the stream, or the span does not end.

**Content.** The default content mode, `metadata_only`, keeps prompts and responses out of spans. Setting `traces.content_mode` (the Python option name) to `content` includes them, but a stream's span carries the model response only when you read the stream through the method for your language:

| Language | Method |
| --- | --- |
| Python, TypeScript | `messages.stream()` |
| Go | `Messages.NewStreaming()` |
| Java | `messages().createStreaming()` |
| C# | `Messages.CreateStreaming()` |
| PHP | `messages->createStream()` |
| Rust | `create_stream(params).accumulate()` |

**Position in the trace.** A span that your application opens during the read loop, such as one that times rendering a chunk, lands beside the SDK span as a sibling. It is not a child of the SDK span. One span of your own that wraps both the call and the loop groups them all.

The wrapping span also addresses a more general problem: SDK spans that fail to nest under your spans. The remedy is to call the SDK from inside one of your spans and to check the setup of the tracer provider, the OpenTelemetry object that creates spans and passes them to your exporter. In Go, spans created by a tool must be started from the `ctx` that the tool runner passes to that tool, so that they nest under the tool span.